**Q: I run a lot of background sessions in Claude Code. After an update, do the idle ones still trickle over to the new version a few per minute?**

That pacing ended with Claude Code v2.1.206. The supervisor is what starts and restarts the processes of background sessions. From v2.1.206, after the supervisor restarts into a new Claude Code version, it began restarting the remaining idle background sessions onto that version in the background, instead of handling a few per minute.

The change covered idle sessions, and it is triggered by the supervisor itself restarting into the new version. You can see these sessions in agent view, which opens with `claude agents` and is in research preview.